**Questions and answers: what Claude Code 2.1.335 can now tell you**

Claude Code is Anthropic's agentic coding tool. Some additions in version 2.1.335 report information to hooks, to mods or to the user.

*How can a hook learn that a turn was cut short?*
It can use `Interrupt`, a hook event added in this release. The event fires when a turn is interrupted.

*Does `Interrupt` say who was responsible?*
Yes. It says whether a person, another session or the system stopped the turn.

*What does a mod learn when a Stop arrives?*
The `session.stop` mod event now carries `source` and `via`. They say who sent the Stop and how it arrived.

*Can a mod gather information before deciding which hooks to register?*
It can. Mods may call `on()` inside their `session.start` hook, so hooks can be registered based on a fetch or an MCP call.

*How does a user see the verification programs on an account?*
The `/access` command shows the verification programs that the user's claude.ai account is in, such as the Cyber Verification Program.

*Is there a way to tell which plugins an organization requires?*
The output of `claude plugin list --json` gained `requiredByOrganization` for plugins that the organization requires.

*Does `/status` confirm that telemetry reached the organization's collector?*
No. Its Telemetry row says what the session is set to send to the collector, since it cannot tell whether the data arrived.